A follow-up question to Claude in Rust reuses the params of the previous request, extended with the reply and then the new user message. That holds for ordinary replies only. If the reply was refused, came back empty, or was cut off in a tool call, leave it out. Anthropic's beta Rust SDK for the Claude API does the extending with two chained `add_message` calls:

```rust
params.add_message(message).add_message(MessageParam::user("Give me a shorter version."))
```